**`progressToken` does not oblige an MCP server**

`progressToken` lets a Model Context Protocol (MCP) client ask for progress updates, but it does not force the server to provide them. Under specification version 2026-07-28, a server that receives a request with this token has three freedoms. It MAY choose not to send any progress notifications, it MAY send them at whatever frequency it deems appropriate, and it MAY omit the `total` value if the total is unknown.